# Design note: funding two organizations from one billing account

**Product:** Claude for Government
**Audience:** tenant administrators

## Context

An agency plans two organizations, one for policy staff and one for operations staff. In Claude for Government, an organization is a workspace that has its own users, seats, spend caps and product settings. Both organizations will use the same sign-in and provisioning setup, which is shared across the tenant.

## Decision

Both organizations will draw on a single billing account, the pool of credits and seats that funds an organization. This arrangement is supported: each organization links to exactly one billing account, and several organizations can share one. Splitting a single organization's funding across two accounts is not an option.

## Spending limits

An organization with no spend cap is limited only by its billing account's balance. Since the agency wants to limit what each group draws from the shared account, the tenant administrator will set a spend cap on each organization on the **Billing** page.

## Choices that need Anthropic to change

Three situations call for contacting Anthropic:

- The billing account needed for a new organization isn't listed when the organization is being added.
- An organization has to switch to a different billing account later.
- An organization needs a new name.

The agency will therefore agree on both names and confirm the billing account before creating the organizations. If operations later needs separate funding, the tenant administrator will ask Anthropic to change that organization's account.